**Q: Where's the domain verification page for SSO? Can't find it in Claude Console.**

In Claude Console it's the **Identity and access** settings at platform.claude.com/settings/identity, but that page shows up only if your organization has worked with Sales to enable SSO or has completed a merge proposal. If neither has happened, that explains why it's missing. For Claude Team and Enterprise plans the location is different: use the **Organization and access** settings at claude.ai/admin-settings/organization. On either page, you add and verify domains for single sign-on in the **Domains** section.